**Letters from a great-grandmother**

A family-history app lets people ask Claude about transcribed letters. One user asks who "Aunt Rosa" was, and the developer assumes that a model trained on so much text will have the answer somewhere. The reply improves only after the app places the transcriptions in the prompt.

Two different things are at work here. The training data is the large corpus that the language model learned from. The context window is the amount of text that the model can look back on and reference while it generates new text, and it serves as the model's "working memory." For questions about these particular letters, the developer includes the relevant transcriptions in the request to the Claude API, which puts them in the context window where Claude can refer to them.